A piano-practice app lets teachers push fresh guidance, such as "focus on the left hand this week," into a student's ongoing coaching session. The engineer wants a deploy-time check that refuses any model unable to take such updates.

On Claude Managed Agents those updates are `system.message` events, which add system-level context to a session already underway. The feature is gated on the agent's primary model, and the allowlist is:

- Claude Fable 5, Claude Fable 5.1 and Claude Fable 5.2
- Claude Mythos 5, Claude Mythos 5.1 and Claude Mythos 5.2
- Claude Opus 4.8 and later
- Claude Sonnet 5.5 and later
- Claude Haiku 5.5

A check by family name alone would be wrong, because Claude Sonnet 5 is not supported. With an unsupported primary model, the event is rejected with the validation error `model_does_not_support_mid_conversation_system`. Subagent models are not considered, so the check can ignore them.